**I've downloaded the `claude` binary for our Claude apps gateway image. Can I copy it straight in? Also, our CI runners can't reach outside hosts.**

Two steps come before the copy. First, verify the binary against the GPG-signed `manifest.json` that belongs to that Claude Code release. Second, make it executable:

```bash
chmod +x claude
```

After that, copy it into the build context.

For runners that can't reach the release host, `downloads.claude.ai`, mirror the release into your internal registry and have builds pull from there. Also pin the version that your fleet runs, so the image is built from a specific release.